Not every organization can switch Claude off in a Slack channel through the beta Claude Tag API, which is offered only to Claude Enterprise organizations. Since removing a channel normally depends on Claude being off, those organizations follow a different rule: their removal request goes through while Claude is still on. What puts an organization under that rule is a restricted compliance configuration, of which zero data retention is one example. Anyone without such a configuration usually has to turn Claude off first.